**Q: I thought every message from another session showed up as a task notification, and that a finished background task had its own subkind. My TypeScript Agent SDK handler matches neither. What am I missing?**

Both assumptions are off. A background event such as a finished task does arrive with `kind: "task-notification"` on its `origin`, but it has no `subkind`.

Messages between sessions depend on which tool sent them. The cross-session `SendMessage` tool doesn't produce task notifications: its messages carry `kind: "peer"` together with the peer origin fields, such as `from` and `name`. The similarly named `send_message`, a server-side tool that cloud sessions use to message each other, is the one whose deliveries come in as task notifications. Check `origin.kind` first, and treat `subkind` as optional.